**`inferenceVertexOAuthLoginHint`**

`inferenceVertexOAuthLoginHint` is a string key for in-app Google sign-in in Claude Desktop on 3P with Google Cloud's Agent Platform (formerly Vertex AI). It pre-fills Google's account chooser and forwards the user to your federated identity provider (IdP). The value can contain the placeholder `{username}`, which expands to the user's operating system login name. The key carries the label **Google OAuth login hint** and has been available since Claude Desktop 1.12603.0.